Reddit MCP Buddy, the Claude marketplace plugin that brings Reddit browsing to Claude Desktop, provides five tools. Its listing on claude.com gives their names in this order:

```
browse_subreddit
search_reddit
get_post_details
user_analysis
reddit_explain
```

These five make up the complete tool list shown on the plugin's marketplace page, which presents them under the heading "Tools."